**`workflow_run.error`**

`workflow_run.error` reports either an error of a workflow run or a start that the server refused. It belongs to Claude Managed Agents (beta), where a run executes an agent-written multi-agent program. Its `error` has a `type` and a `message` that is safe to log. A run that ends in `error` gets this event, with the same error, before `workflow_run.status_ended`. Log it, but don't treat it as the end. A `null` `workflow_run_id` means no run started; otherwise keep tracking the run until `workflow_run.status_ended`.